The network team at a video game studio has agreed to let the long-running connection from the studio's build-status tools pass through the corporate proxy without decryption. The developer now wants to know which containers still need the company's root certificate.

For an MCP tunnel in Claude Enterprise, this choice is called exempting the tunnel client. It hides the connect token from the TLS-intercepting forward proxy, which then sees only the setup component's requests and its setup token.

With a setup token, the developer adds the forward proxy's certificate authority (CA) certificate to `tunnel-gateway` alone, because that image runs the setup component. With the studio's own certificates and no setup token, no image needs the CA, and the developer moves straight to configuring the forward proxy. One caution applies: if the setup component created a running install's CA, the setup token rule holds even after the token is revoked.